An engineering manager, Dana, is estimating how long it will take to wrap Zoom's co-browsing endpoints in her company's internal client library. Before assigning the work, she wants to know how many calls there are and which HTTP methods they use.

The Cobrowse SDK API reference in the partner-built Zoom plugin, part of Anthropic's knowledge-work-plugins repository, shows a small surface. According to that reference, the Zoom Cobrowse SDK API has 4 endpoint operations on 4 path templates. All four sit under one tag, Sessions, a tag being the heading under which the operations are grouped. Every one of them is a GET request:

```
GET /cobrowsesdk/live_sessions
GET /cobrowsesdk/past_sessions
GET /cobrowsesdk/sessions/{sessionId}
GET /cobrowsesdk/sessions/{sessionId}/users
```

Dana can scope the task as four read calls, since the inventory lists no other method.